**`'claude-opus-5-5' does not support tool types: computer_20251124.`**

This line opens the 400 `invalid_request_error` that the Claude API returns when Claude Opus 5.5 is sent `computer_20251124`, a computer use tool version it doesn't accept. The quoted part is the requested model, and the part after the colon is the rejected type. The wording isn't specific to computer use: any Anthropic-defined tool type that a model doesn't support produces the same message. Further along, after `Did you mean one of`, come the tool types that the model does accept.